**Our code lives in Perforce, where files stay read-only until someone opens them for edit. I'm worried Claude Code will just write over them. Can I prevent that?**

Set the `CLAUDE_CODE_PERFORCE_MODE` environment variable, which arrived in Claude Code 2.1.98 on April 9, 2026. While it is set, the three file-changing tools Edit, Write and NotebookEdit fail when they target a read-only file, and the failure carries a hint to use `p4 edit`. That replaced the outcome you're worried about, a silent overwrite of the read-only file. The behavior was introduced as an opt-in: it applies only when the variable is set.